**Q: I see a `MessageSelector` context for Claude Code keybindings, but I can't find any actions for it. How do I control the list in the rewind menu?**

`MessageSelector` has no actions or default bindings of its own. The rewind menu's message list uses the Select actions, the ones for generic lists such as `select:accept`, with their default keys. Anything you bind in the `Select` context for those actions applies in this list as well. `Home` and `End` jump to either end of it.

The context exists for changing a key in that one list. Bind a Select action inside a `MessageSelector` block of `~/.claude/keybindings.json`, and other lists stay as they are. Before v2.1.283, the list ignored `Select` bindings and had its own actions.